Secure, read-only SQL access for Claude is what the Starburst MCP server provides, as described on the Starburst plugin's page in the Claude marketplace. An MCP server in this setting is what makes a tool available to Claude, and Starburst's makes available a SQL tool for getting data out of federated data sources. The page's list of tools has exactly one entry, spelled `readOnlyQuery`.